**Keeping turn markers out of agent files**

A scenario written as a mock conversation brings a turn-marker shape into a Claude Code agent file, and for that reason this form is marked "do not use":

```
user: "Can you check if everything looks good?"
assistant: "I'll use the reviewer agent..."
```

The preferred alternative is a situation description: third-person prose, free of quoted utterances, that says what happens and how the agent should respond. Anthropic's plugin-dev plugin gives this rule for scenario bodies in "Agent Triggering: Best Practices", a reference of its agent-development skill.